**Traces, metrics, and the Prometheus endpoint**

Traces and metrics from a self-hosted Claude Managed Agents server are opt-in. The server records none until you enable them with the standard OpenTelemetry environment variables, and it sends them only to the places that those variables point to. A Prometheus endpoint offers another way to expose metrics. The server stores neither kind of data, which leaves retention to your collector and your tracing backend.